Claude for Financial Advisors, Anthropic's offering that connects Claude to the tools an advisory firm already runs on, includes a guided setup. The setup is meant to get the firm's team up and running. Anthropic's on-demand webinar "Inside Claude for Financial Advisors" covers the guided setup together with a related question: which of a firm's tools connect today.